The Question Response template in the `review-issue` command of Anthropic's claude-cookbooks repository uses a sample question about the `cache_control` parameter to show how an answer is laid out:

```
Hi @username!

The `cache_control` parameter is needed because... [explanation]

For more details, check out the [prompt caching documentation](https://docs.claude.com/en/docs/build-with-claude/prompt-caching).

If you have follow-up questions, our [Discord](https://anthropic.com/discord) is a great place for discussion!
```

It has an explanation placeholder, a documentation link and a pointer to Discord for follow-ups.